**From shared keys to per-agent credentials: the reasoning behind Workload Authorization Grant**

Authorization today often assumes that a person stands behind every request. Anthropic made this observation in its December 8, 2026 announcement of support for Workload Authorization Grant (WAG), an open standard for agent access. The assumption holds when an agent acts for one person and can use that person's sign-in. It breaks down once agents work on behalf of teams and organizations, where they often rely on a shared API key or a service account.

Anthropic names three consequences of credentials that are not tied to a single agent. First, the system receiving a request cannot tell which agent is calling. Second, agents often end up with more access than they need. Third, cutting off one agent means replacing the key for all of them.

WAG replaces the shared secret with a credential for each agent. The agent's platform, such as Claude Tag or Claude Managed Agents, gives the agent a short-lived credential of its own. The agent presents that credential to the authorization server of the system it wants to use. The authorization server checks that the credential came from a trusted platform and then returns an access token.

No keys are shared in this exchange, and access is scoped to the permissions of the agent. The results correspond to the three problems. Every agent can be traced across systems, every agent can be given only the access it requires, and access can easily be revoked without affecting other deployments.